Tunde is building a recipe site in PHP and wants Claude to turn pasted cooking notes into tidy ingredient lists. He is about to download a library's files and copy them into a folder of his project, as he did on older sites.

He doesn't need to copy anything. The Anthropic SDK for PHP, the library for reaching the Claude API from PHP code, is installed with Composer in one command:

```sh
composer require "anthropic-ai/sdk:^1.25.0"
```

Here `anthropic-ai/sdk` is the package name and `^1.25.0` is the version constraint. Tunde should check two conditions as well. His PHP version must be 8.1.0 or later, and the SDK needs a PSR-18 HTTP client. If his project has none, `composer require guzzlehttp/guzzle` adds Guzzle to fill that role.